A freelance web developer has a dozen helper agents in Claude Code, and most of their definitions don't name a model. He has started editing the files one by one so the helpers run on a different model from his main conversation.

One environment variable covers them all. `CLAUDE_CODE_SUBAGENT_MODEL` is the default model for subagents, agent team teammates, and workflow agents that aren't assigned a model another way. The value can be an alias such as `haiku` or a full model name:

```json
{
  "env": {
    "CLAUDE_CODE_SUBAGENT_MODEL": "haiku"
  }
}
```

With this in `~/.claude/settings.json`, his unassigned agents use the `haiku` alias. It is only a default, so an agent that gets its model another way keeps that model. Giving the variable the value `inherit` has the same effect as leaving it unset.